**`BetaAnalyticsProjectActivity` and related project types**

`BetaAnalyticsProjectActivity` is an object in the Claude API's beta Analytics API that holds per-project activity data for a given day. Two other project types accompany it. `BetaAnalyticsProjectGroupBy` is a dimension to group chat project activity by, with two possible values. `BetaAnalyticsProjectCreatorActor` represents the user who created the project, identified by user ID and email address.

```
BetaAnalyticsProjectGroupBy = "rbac_group_id" or "user_id"
```